A deputy IT director for a school district has little time and wants to know what a vendor session contains before she watches it. She mainly hopes to see a real government application being worked on.

Anthropic's on-demand webinar "Claude Code for State and Local Governments" has three parts. It opens with a brief overview of Claude Code, Anthropic's agentic coding tool, and of how state and local governments are deploying it against real use cases. A two-part demo follows, showing a policy change and a modernization assessment on a real benefits app. The session ends with the floor open for audience questions.

The demo is the part that answers her need, and Anthropic bills the session as demo-first. The featured speakers are Michael Lai (Public Sector GTM) and Lizzie Alvarado Ford (Applied AI), both of Anthropic.